**Test plan: settings to validate yourself before shipping a Claude Opus 4.8 QA agent**

Suppose a quality-assurance agent built on Claude Opus 4.8 does three jobs: it reviews pull requests, clicks through a desktop build, and checks pages of a web app. Tool support is fixed, while prompts, image sizes, and effort call for measurement.

*Fixed facts, no experiment needed*

* For the desktop build, the agent needs computer use, the capability of operating a computer from images of the screen. Claude Opus 4.8 accepts either the `computer_20251124` tool version or the `computer_toolset_20260801` toolset.
* For work inside webpages, Claude Opus 4.8 supports the browser use tool, identified as `browser_toolset_20260801`.

*Experiment 1: review prompt wording*

Choose a subset of your evals or test cases. Run each candidate review prompt against it and record recall, the share of known bugs that the model reports, or F1 score, which combines recall with precision. Keep iterating until the numbers confirm a gain.

*Experiment 2: image resolution*

If the desktop runs are particularly cost-sensitive, try 720p and 1366×768. Both are cheaper options on which Claude Opus 4.8 performs strongly in computer use. Run your own desktop tasks at each size to see which setting fits this application.

*Experiment 3: effort*

The effort parameter trades capability for faster speed and lower cost. Repeat the desktop tasks at more than one effort level, because experimenting with effort can also help tune how Claude Opus 4.8 behaves during computer use.

Record the chosen prompt, resolution, and effort level next to the results that justified them.